**`claude_project_id` in Get Cost By Dimension**

`claude_project_id` is a dimension of the Claude API's beta endpoint `GET /v1/organizations/analytics/cost` that gives the claude.ai Project in which usage ran. The value is the Project ID, for example `claude_proj_...` or `chan_...`, and never the Project name. It is for Claude Enterprise organizations only, and where an organization can't use it, a request that groups or filters by it gets a 400. Grouping by it cannot be combined with `group_by[]=rbac_group_id` or the `rbac_group_ids[]` filter.